**Q: One request budget or two?** Sizing a service on Claude Managed Agents. I assumed every call draws from one requests-per-minute pool, and that each microservice gets its own pool. Right?

**A:** Neither assumption holds. Claude Managed Agents, which is in beta (header `managed-agents-2026-04-01`), rate-limits its endpoints for each organization, so all of your organization's services count toward the same limits. There are two limits, split by the kind of operation:

| Operation | Limit |
| --- | --- |
| Create endpoints (such as agents, sessions, and environments) | 300 requests per minute |
| Read endpoints (such as retrieve, list, and stream) | 1,200 requests per minute |

Total your create calls and your read calls separately across the organization, then compare each total with its own row. Organization-level spend limits and usage-tier rate limits apply as well.